**I keep putting off the boring stuff in my repo, like missing tests and a pile of lint warnings. Is Claude Code any use for that kind of grunt work?**

Yes, tedious chores are a good fit for Claude Code, Anthropic's agentic coding tool. It can write tests for code that has none, fix lint errors across a whole project, resolve merge conflicts, update dependencies, and write release notes.

You can hand it the job straight from the command line by putting the task in quotes after `claude`:

```bash
claude "write tests for the auth module, run them, and fix any failures"
```

That single instruction asks Claude Code to write the tests for the auth module, execute them, and repair whatever fails.